The maker of a data-cleaning agent notices charges on his own Claude bill for jobs that a client was supposed to pay for. The job container had the client's token in `ANTHROPIC_AUTH_TOKEN`, but its base image also exported his company's `ANTHROPIC_API_KEY`.

That combination explains the bill. The client's token is an OAuth access token from Linked billing, part of the Claude Platform OAuth beta, and it bills only that client when it is the credential sent. Some clients send the API key instead, and Anthropic can then bill him. Those clients are the `ant` CLI and an Anthropic SDK client that reads the token from `ANTHROPIC_AUTH_TOKEN`.

The fix is to unset `ANTHROPIC_API_KEY` wherever a customer's access token is used, which here means removing it from the job container's environment before the agent starts.